A web designer plans to ask Claude for code-generated artwork for a portfolio page and wants to know which files to expect and in what order. The algorithmic-art skill in Anthropic's anthropics/skills repository on GitHub lays out a two-step process.

1. Algorithmic Philosophy Creation, which produces a .md file. An algorithmic philosophy is a computational aesthetic movement that is later expressed through code.
2. Expression of that philosophy as p5.js generative art, which produces .html and .js files.

Each file type has its own job. The .md files hold the philosophy, the .html files are the interactive viewer, and the .js files contain the generative algorithms. The written philosophy comes first, because the second step receives it and turns it into code.